The address mcp.supersurf.app is where one part of a Claude surfing plugin connects. That part is a connector, and it is one of two components the plugin includes. The other component, supersurf-forecast, handles questions about surf spots, tides and nearby surf schools. Together, the connector and supersurf-forecast form the contents of the Supersurf plugin in the Claude marketplace.